The product manager of an online tutoring service is sketching the path a student follows into a Zoom lesson. He would like a quick technical check to come first, ahead of any step that depends on authorization, and asks his engineer whether that order is workable.

The engineer points to the probe-sdk skill reference in the partner-built Zoom plugin for Claude, in the anthropics/knowledge-work-plugins repository on GitHub. According to it, Zoom's Probe SDK, which runs diagnostics, "is suitable as a lightweight preflight page before auth-sensitive flows." A preflight page is a check shown before the main flow begins. The reason given is that no OAuth credentials are required; OAuth is the authorization method in which an app obtains access tokens.

So the diagnostic page can come first, and the steps that do depend on authorization can follow it.